**Showing your own camera in a Zoom Video SDK window**

Displaying the local camera in a Windows app can take four calls in the Zoom Video SDK. First `sdk->getSessionInfo()` returns the session, then `session->getMyself()` returns the local user, and `myself->GetVideoCanvas()` returns that user's canvas. The last call points the canvas at the window handle, here `selfVideoHwnd`:

```cpp
canvas->subscribeWithView(selfVideoHwnd, aspect, resolution);
```

The Zoom plugin's `video-sdk/windows` skill gives this as Option A of its two choices for self video, the one that uses the Canvas API.